**If `ANTHROPIC_GOOGLE_CLOUD_WORKSPACE_ID` is already set on the host but one job must use another workspace, which value does the SDK client for Claude Models on Google Cloud (Anthropic managed) take?**

The value passed when you create the client wins over the environment variable. In Python (the client is in beta):

```python
from anthropic import AnthropicGoogleCloud

client = AnthropicGoogleCloud(
    project="my-project-id",
    workspace_id="wrkspc_01AbCdEf23GhIj",
)
```

Other languages spell the options differently:

| Language | Project | Workspace |
| --- | --- | --- |
| TypeScript, PHP | `project` | `workspaceId` |
| Go | `Project` | `WorkspaceID` |
| Java | `.project()` | `.workspaceId()` |
| Rust | `.project()` | `.workspace_id()` |
| C# | `GoogleCloudClientOptions.Project` | `GoogleCloudClientOptions.WorkspaceId` |

The host's variables can stay in place for your other jobs.